**Reachable addresses are possible recipients**

Every address a sandbox can reach is somewhere a prompt-injected agent could deliver the content it has read. For self-hosted Claude Managed Agents (beta) sessions on Kubernetes, the size of that set depends on the network policies in force. Left at their defaults, the policies open the public IPv4 internet to each sandbox. Narrowing the set is the purpose of restricting network egress, which the `cma-sandboxes` Helm chart handles through its `egress` settings.